**Q: New doc showed up in our Claude Security scan project. How do I find out who added it, via API?**

Query the Claude Compliance API activity feed for the type `claude_security_knowledge_document_created`. Each such activity, a `ClaudeSecurityKnowledgeDocumentCreated` object, records that a knowledge document was created in a Claude Security scan project.

```
GET /v1/compliance/activities?activity_types[]=claude_security_knowledge_document_created
```

The `actor` field identifies who created the document. The document itself is named by `memory_id`, its memory ID, which looks like "mem_...". Two more fields place it: `scan_project_id` (for example "spj_...") is the scan project the document belongs to, and `workspace_id` (for example "wrkspc_...") is the workspace that scan project belongs to. Match on `scan_project_id` to pick out the events for your project.